The `--beta` flag of the `ant` CLI is how you supply the Enterprise Frontier Safeguards (EFS) beta value on Admin API workspace requests that set `inference_data_privacy`, such as attaching or detaching customer-owned storage on Google Cloud Storage. The CLI doesn't add `anthropic-beta: efs-2026-10-01` to those requests, even though it does on External Storage requests. Add this to the workspace command:

```bash
--beta efs-2026-10-01
```